"Where do I put the URL of our scheduling service?" asks a developer who is describing an availability check to Claude for a tutoring marketplace's help chat. She has written a name, a description and an input schema, and sees no field that connects them to her backend.

With client-side tool use on the Claude API, that connection lives in her own code. The tool definition does not perform the work. It only signals to the application that a tool should be used, with whatever arguments Claude specifies. In a Python app calling `claude-opus-5-6` through the Anthropic SDK, the signal arrives as a `tool_use` content block carrying the tool's `name`, its `input` arguments and an `id`. Her application reads that block, runs its own function, which can call an HTTP endpoint or a database, and sends the outcome back in a `tool_result` block.